**An agent that asks to step outside its confinement**

While reading his deployment agent's logs, a platform engineer named Ravi notices tool calls asking to run a command outside the confinement he turned on. He wants to know where that ability comes from and how to switch it off.

It comes from the `allowUnsandboxedCommands` field of `SandboxSettings` in the TypeScript Agent SDK. The field defaults to `true`, which lets the model request running commands outside the sandbox by setting `dangerouslyDisableSandbox` in the tool input. Such a request falls back to the permissions system. Some of these requests skip a `canUseTool` handler, for example when an allow rule like `Bash(curl *)` approves the command. To withdraw the ability, Ravi sets the field to `false` in the options of `query()`:

```typescript
options: {
  sandbox: { enabled: true, allowUnsandboxedCommands: false }
}
```